**Q: What does one request to the Compliance API's Security posture results endpoint actually hand back?**

It returns a snapshot of a single organization's control results at the moment of the request. A control is one recommended setting or practice, such as single sign-on. Each control in the response comes with its `id`, its `display_name` and a `rating`, which is `passed`, `failed`, `not_attested` or `descriptive`.

No history is included. Changes over time belong to the Activity Feed.

The endpoint is the tool for reporting across the organizations under a parent organization, with one call per organization. It takes `read:compliance_org_data` or `read:org_audit` and serves Claude Enterprise organizations that meet the availability conditions. The response leaves out some controls and some attestations.